**Why traces need no separate collector settings**

Someone who already sends Claude Code metrics or events to a collector doesn't have to describe that connection again for the beta traces feature. Spans take their endpoint, protocol, headers and mTLS (client certificate) setup from the shared settings, known as the common OTLP configuration, where OTLP is the OpenTelemetry Protocol. A developer who adds credentials or an endpoint for just one signal should know that these can be removed when Claude Code starts on a machine that has managed settings.